Priyanka, a clinic scheduler, noticed that her agent flagged a routine vendor email as urgent twice in one week. She wanted the people who build the product to know, and she started searching for a support form to fill out.

She can report it without leaving the conversation. Claude Duet (research preview), the proactive agent you message like a coworker, takes feedback and issue reports directly in the chat. You describe what happened in plain words, and Claude Duet passes the report to the Claude Duet team.

Priyanka could type or say something like: "I want to report a problem. You marked a routine vendor email as urgent on Monday and again on Thursday." The same route works for general feedback as well as for things that went wrong. For more on known limitations during the research preview, she can turn to the help center.